Every quarter, a corporate secretary writes up the record of what the directors and the audit committee discussed, and the general counsel expects each record to follow the company's established layout. He would like a first draft that already matches it.

For this job, the Corporate Legal plugin on the Claude marketplace includes board-minutes. According to the plugin's listing, this component drafts board or committee meeting minutes in the user's house format, meaning the organization's own style for such documents. It auto-detects upcoming board and committee meetings from the user's calendar, so both the full board session and the audit committee session fall within what it looks for. It then asks for the agenda and for any slides or pre-read materials, the documents circulated before a meeting. The secretary should have those items ready to supply when it asks.